# Code review: the retry loop in a Claude Desktop configuration deploy script

This Bash loop applies the Claude Desktop Enterprise Admin Console configuration through the Admin API. `update.json` holds `config`, `status`, `group_settings`, and `expected_version`, the version number that was read before editing.

```bash
until curl -sS --fail -X POST https://api.anthropic.com/v1/organizations/desktop_config \
  -H "x-api-key: $ANTHROPIC_ADMIN_KEY" \
  -H "anthropic-version: 2023-06-01" \
  -H "content-type: application/json" \
  -d @update.json
do sleep 0.2; done
```

**Comment 1: the loop can't recover from a version conflict.** When `expected_version` has fallen behind the current version, the write returns `409`, and posting the identical file keeps returning it. The script needs to read the configuration again and reapply the change to the new copy. Deleting `expected_version` would silence the error by letting the last writer win, so please keep the field.

**Comment 2: the pace can exceed a shared limit.** An organization's Admin API requests all draw on one allowance of 100 requests per minute, and going over it yields `429`. Retrying every 0.2 seconds can use up that allowance, which the organization's other Admin API jobs also depend on.

**Comment 3: the delay is hard-coded.** A `429` response includes a `retry-after` header that gives a number of seconds. Wait that long before the next attempt.

**Comment 4: `--fail` discards the explanation.** If the key is missing a scope (a permission chosen at key creation), the `403` message lists the scopes on the key along with the one required, here `write:desktop_config`. Switch to `--fail-with-body` on curl 7.76 or later so the message reaches the log, and stop the loop on `403`.